**Which fields in our collector tell us who a Claude Desktop on 3P record belongs to, and do those fields appear in Anthropic's telemetry too?**

Look for two attributes: `enduser.id` and `process.owner`. They provide user attribution in the OpenTelemetry export, the feature of Claude Desktop on third-party (3P) that sends session activity to a collector that your organization operates.

The app attaches both attributes to that export alone. The telemetry bound for Anthropic, which by default consists of crash reports and product analytics, carries neither `enduser.id` nor `process.owner`. A query that groups activity by user through these attributes therefore belongs in your own collector's data, and you have that data only after you set the export up, because it is off until then.